**Our ops team is drawing up an ownership chart for Claude Managed Agents. Which rows move to our column with `config.type: "self_hosted"`?**

Three rows move: container lifecycle, hardening and networking. With `config.type: "cloud"`, Anthropic runs the container and takes care of all three. With `self_hosted`, the agent loop still runs on Anthropic's orchestration layer, but tools such as bash and file operations execute in a container that you operate.

For the hardening row, write down three baseline settings: run the container as a non-root user, make its root filesystem read-only, and drop Linux capabilities. The environment config won't do any of this for you. `{"type": "self_hosted"}` is the whole config, with no pool, capacity or networking sub-fields.